**Claude Tag channel sessions and github.com repositories**

A Claude Tag channel session in a Claude Code self-hosted environment can take on a github.com repository only when the channel itself has access to it. This holds even when the runner can clone the repository. The channel's access comes from settings on GitHub and in your Claude organization, and the runner's git credentials don't provide it. Self-hosted environments are in public beta on Team and Enterprise plans.